A backend engineer kicked off a cloud bug hunt ten minutes ago and has lost track of it under other output. She considers cutting it short to collect whatever it has found so far.

Claude Code manages ultrareviews, the research-preview reviews launched with `/code-review ultra`, through one command:

```text
/tasks
```

From there she can see running and completed reviews, open the detail view for one of them, or stop a review in progress. Stopping will not give her an early look, though. Claude Code archives the review's cloud session and returns no partial findings, and a review stopped early still uses a free run or bills for the portion that ran. A review typically takes 5 to 15 minutes, so at ten minutes in, waiting is her way to get results.